**Q: If I leave effort unset on the Claude API, what do I get? I figured it was `high` everywhere.**

Only Claude Fable 5.2 defaults to `high` among the latest models. Claude Opus 5.6, Claude Sonnet 5.6 and Claude Haiku 5.5 all default to `medium`. The effort parameter steers how much a model thinks under adaptive thinking, and these defaults are the ones for the Claude API.

To run at any other level, set effort explicitly. This matters when you compare models: with effort omitted, a test of Claude Fable 5.2 against Claude Opus 5.6 has Fable 5.2 at `high` and Opus 5.6 at `medium`. Specify the level in both requests if you want to control that variable.